**Where's the list of commands and skills in the Claude desktop app's Code tab?**

There are two ways to reach it: type `/`, or click **+** and then **Slash commands**. Either route lets you browse three kinds of entries: the built-in commands of Claude Code, custom skills, and plugin skills. A skill is a reusable prompt that you invoke when you need it, and plugin skills are the ones that come from plugins, which you install to add capabilities.

Typing `/` suits you if your hands are already on the keyboard, while the **+** button gives you a route with the mouse. One command to try is `/code-review`, which has Claude review the changes in your session.